**`passively-stop-share` and `share-privilege-change` (Zoom Video SDK for Web)**

`passively-stop-share` fires in the Zoom Video SDK for Web when the current user is forced to stop screen sharing. The Zoom plugin's event-handling guide gives `'PrivilegeChange'` and `'AnotherShareStarted'` as examples of the reasons. A related event, `share-privilege-change`, reports that the share privilege changed and exposes the value as `payload.privilege`.

```javascript
client.on('passively-stop-share', (payload) => {
  console.log('Forced to stop sharing:', payload);
  // Reasons: 'PrivilegeChange', 'AnotherShareStarted', etc.
});

client.on('share-privilege-change', (payload) => {
  console.log('Share privilege:', payload.privilege);
});
```